**I'm new to MCP Apps. Once my app is out in Claude's side panel, how do I send it back into the chat?**

Request the `inline` display mode, which is the mode Claude reports for a view shown in the conversation. This works for a view (one rendered instance of your app's UI) that supports `inline`. In the view's TypeScript, `app` is the `App` instance from the MCP Apps SDK:

```ts
const { mode } = await app.requestDisplayMode({ mode: "inline" });
```

One exception applies: while an approval or sign-in prompt is open, Claude refuses an `inline` request from the side panel. The call still resolves in that case, with the view's existing mode, so check whether `mode` is `inline`.